Terse or lengthy, plain or technical, broad overview or close detail: a developer building a legal summarizer on the Claude API can ask for any of these. A one-paragraph brief for a busy partner and a clause-level digest for an associate can both come from Claude Opus 5.6. The difference lies in what the prompt says, because Claude adapts to various summarization styles when the prompt's details are changed to guide it.